Two items on Hannah's list in the consumer protection clinic are finished, though for different reasons. She filed an answer in one case yesterday. In another, the parties settled, so a pending motion date no longer matters. She wonders whether both should be cleared the same way.

They should not. The `/deadlines` skill in the legal-clinic plugin of Anthropic's claude-for-legal repository has a separate flag for each. For the filed answer she uses `--complete [id]`, which marks the deadline done, but only after confirming with the student that the work was actually filed or submitted. For the settled case she uses `--close [id]`, which closes a deadline without completing it. Closing requires a rationale in the notes, so Hannah must write why the date no longer applies, in her case that the matter settled.